**The Terraform Registry pages for the Anthropic provider**

The Terraform Registry, at `https://registry.terraform.io/providers/anthropics/anthropic/latest/docs`, holds a reference page for each resource of the Anthropic Terraform provider, with its arguments and attributes. The Registry's list is the complete one: the provider ships more resource types than the Claude Platform docs describe. Some of the resources come with deletion protection, a setting that is on by default and that makes `terraform destroy` stop with an error for as long as it stays on.